Analyzing business intelligence (BI) data, visualizing trends and answering complex business questions are the three uses named in one Claude marketplace listing, which sums up its purpose in the line "Turn natural language into data insights." The plugin that makes this claim is Zoho Analytics, and the listing says that these tasks are carried out using Zoho Analytics.